If a hook should be active only for the duration of one Claude Code subagent's work, define it in that subagent's frontmatter. It runs while the subagent does and is dropped when the subagent is done. To act at the moment the subagent completes, you can write a `Stop` hook there, because Claude Code turns it into a hook for the subagent completion event, `SubagentStop`.